**How to write separate prompts for the first and later sessions of a Claude task**

When a coding job will span several context windows, write two prompts rather than one. The technique applies to current Claude models, including Claude 4.6 and later models and Claude Haiku 4.5. The very first window builds a framework, and every window after it iterates on a todo-list.

**Step 1: write the setup prompt.** Ask for tests before any implementation, tracked in a structured file, since this leads to better long-term iteration. Ask also for a setup script that gracefully starts servers and runs test suites and linters, which spares Claude from repeating that work in each fresh window.

```text
Before implementing anything, write tests for this project and track them in tests.json.
Create init.sh to start the servers and run the test suites and linters.
Write a todo-list for the remaining work.
```

**Step 2: write the continuation prompt.** A fresh window should be told precisely how to start: find its directory, read the saved state, and try a basic integration test by hand before adding features. Here `progress.txt` is a file of freeform notes from earlier sessions.

```text
Call pwd; you can only read and write files in this directory.
Review progress.txt, tests.json, and the git logs.
Manually run through a fundamental integration test before moving on to implementing new features.
Then continue with the todo-list.
```

**Step 3: protect the tests.** Remind Claude why they matter with a sentence such as: "It is unacceptable to remove or edit tests because this could lead to missing or buggy functionality."